After handing off an integration last month, a developer at a landscaping franchise deactivated its Claude key. Today her team's "working keys" tile still shows it, next to another key that fails with 403 on every settings call.

The tile displays the raw `api_keys` array from the Compliance API's effective organization settings endpoint (`GET /v1/compliance/organizations/{org_uuid}/settings`), and that array is broader than the set of usable Compliance Access Keys. Deactivated keys are included with `is_active: false`, so you can review keys that previously had access. Keys carrying only the retired `read:compliance_org_settings` scope also stay listed for audit and cleanup visibility, even though that scope no longer grants access.

Two checks fix the tile. Move entries where `is_active` is `false` to a history view, and flag entries whose `scopes` holds only `read:compliance_org_settings` for cleanup. Their replacement is a new key with `read:compliance_org_data`.